Back from a long leave, a product manager finds her launch project intact, with its instructions and reference files, but a comparison table that Claude produced in one of its tasks is gone.

Automatic deletion of idle sessions in Claude Desktop on third-party (3P) draws this line on purpose. The app keeps each project, with its files, instructions, and memory, and it keeps the user's memory. Files that Claude made in a project's chats and tasks, and didn't save in the project's folders, are outputs of those chats and tasks. They're deleted with the session once the period in `chatSessionRetentionDays` or `taskSessionRetentionDays` applies.

Her table lived only in the task's outputs, and deleted sessions can't be recovered. For future deliverables, she can have Claude save the file in one of the project's folders, where it stays after the task is deleted.